**Adding an existing agent to a multiagent roster in Claude Managed Agents. What should I check about geography first?**

Check that its `inference_geo` matches everyone else's. That field sits inside an agent's `model` object and pins the geography that serves its model requests. A multiagent setup must be uniform on it, which leaves two acceptable arrangements:

- The coordinator and every roster member carry the same value, either all `"us"` or all `"global"`.
- None of them has a pin.

Anything in between isn't allowed. A `"global"` member can't join a coordinator pinned to `"us"`, and an unpinned member can't join a pinned coordinator, or the reverse. For a roster pinned to `"us"`, a member on `claude-opus-5-6` would use this `model` value:

```json
{"id": "claude-opus-5-6", "inference_geo": "us"}
```